**Oral exam: four questions on the Claude Mythos models, with model answers**

*Examiner: Name the Mythos models from oldest to newest, and tell me how their capacity is counted.*

The invitation-only `claude-mythos-preview` came first. Claude Mythos 5 succeeded it, followed by Claude Mythos 5.1 and then Claude Mythos 5.2. The three numbered releases draw on a single combined rate limit, so spreading traffic across them does not raise throughput.

*Examiner: Is Claude Mythos 5.1 simply Claude Fable 5.1 under another name?*

Nearly. `claude-mythos-5-1` is offered only to verified organizations and has Claude Fable 5.1's capabilities, limits, per-token pricing and API behavior. One exception exists: its history-editing check, which applies when earlier turns of a conversation are changed, is enforced by default on the Claude API, Vertex and Foundry. For a new project I would choose `claude-mythos-5-2` if the organization has access and `claude-fable-5-2` if it does not.

*Examiner: A colleague claims no Mythos model ever refuses. Respond.*

That holds for Claude Mythos 5 alone. It ran no safety classifiers, so `stop_reason: "refusal"` does not appear on it. Claude Mythos 5.1 runs safeguards that depend on the access program and can return that stop reason. So can Claude Fable 5, Claude Fable 5.1 and Claude Fable 5.2, and code calling them must handle it.

*Examiner: What does staying on Claude Mythos 5 cost a cache-heavy service?*

`claude-mythos-5` and `claude-fable-5` sit in Claude Fable 5.1's tier with the same limits and per-token pricing, but a cache read on them is $1/MTok against $0.25 on Claude Fable 5.1, a factor of four. Both ids still work, yet `claude-fable-5-2` is the recommended pick for new work.